**Letting a paused session continue without giving up the limit**

A session in Claude Managed Agents (beta) has paused at its spending cap, and its owner wants the work finished but still bounded. Removing the budget would restart the work, yet the session could never be given a budget again, so `"budget": null` is the wrong choice here. The fitting update supplies a replacement cap strictly above the session's consumed list cost. That cap is `max_list_cost`, expressed in cents, so "500" stands for $5.